An API key or token that gets sent in an HTTP header becomes a `bearer` credential when you add it to a Claude Tag Bundle for Claude to use from Slack. Other secrets map to other types in the Claude Tag API, a beta for Claude Enterprise organizations only. If you were given a private key for the OAuth 2.0 JWT (JSON Web Token) bearer flow, pick `oauth2_jwt_bearer`. If you hold a Google Cloud service account's key file, pick `gcp_service_account_key`. For a login made of a username and password, the type is `basic`.